**Three layers that determine which plugins Claude loads in Slack**

Plugin behavior in Claude Tag is easier to reason about when the plugin, the Bundle, and the session are considered separately.

The first layer is the plugin, which supplies components such as skills, hooks, and MCP servers. The Plugins API works at this layer. It uploads a plugin, changes what the plugin contains, and lists the organization's plugins.

The second layer is the Claude Tag Bundle. A Bundle provides Claude with tools in the Slack channels and workspaces that it's attached to, and it keeps a list of plugins to load, so that Claude has each team's workflows in Slack. The Bundle plugins endpoints read this list and replace it. They belong to the Claude Tag API, a beta (header `experimental-claude-tag-2026-10-21`) through which Claude Enterprise organizations, and no others, can read, add, and remove a Bundle's plugins from their own systems.

The third layer is the session, where changes take effect. Once a plugin is added to a Bundle, its hooks and MCP servers run in the sessions that use the Bundle. An update to the list can also end a running session in a channel that uses the Bundle and begin a replacement.

A restriction on the plugin doesn't always reach the session. A plugin whose installation settings make it `not_available`, or limit it to a group of members, can go on loading through a Bundle. Stopping it means removing it from pipeline lists, from each Bundle, and from the other places where it's attached, and a session already under way might keep it regardless.